Priya runs operations at a mid-sized company, and she is choosing which talks from Code w/ Claude 2026 are worth her time. Her question is practical: how can an AI model be useful across a whole business when most of what happens inside the company is invisible to it?

The session that addresses this is "Claude & the self-driving company." Its subject is making company operations fully legible to Claude, meaning that the work of the business is put in a form Claude can read. The session pairs that goal with a method, a single append-only log of all unstructured activity, and with a role for Claude in roadmaps, project planning and coordination. Priya should look for the session under its title, "Claude & the self-driving company," among the Code w/ Claude 2026 sessions.